Keeping track of what a proactive agent is doing for you means finding three things: the conversation, the work in progress, and the finished results. In the phone app for Claude Duet (research preview), each has its own tab along the bottom of the screen, named Chat, Tasks, and Make in that order. A topic that you want to keep separate can go in a channel that you add.